**Finding expired, archived or inactive API keys**

To see only the expired keys in an organization, a Claude API client filters the key listing with the value `"expired"`. The same filter also accepts `"inactive"`, `"archived"` or `"active"`, one value at a time. It is optional, and its name is `status`, a query parameter on the beta List API Keys endpoint, `GET /v1/organizations/api_keys`.

```bash
curl "https://api.anthropic.com/v1/organizations/api_keys?status=expired" \
    -H 'anthropic-version: 2026-10-21' \
    -H "Authorization: Bearer $ANTHROPIC_API_KEY"
```